**Q: New here. Before I can use dynamic workflows in Claude Managed Agents, do I need to create every agent the workflow will run?**

No. A dynamic workflow is a program your agent writes to run many agents in the background, and it gets those agents in one of two ways. It can define them itself; these are inline agents, controlled by `workflows.inline_agents`, which is enabled by default with the `multiagent_20261001` type. Or it can pick them from a list you supply in `workflows.predefined_agents`, made up of agents you already created. Once the run starts, you follow it by its phases. The feature is in beta, and Amazon Bedrock doesn't accept the `multiagent_20261001` type.